**Seeing Unknown Tool and Invalid Parameters on demand**

The MCP Inspector has two error panels for JSON-RPC code `-32602`, and each can be triggered deliberately. For **Unknown Tool**, issue a `tools/call` with a name the server's `tools/list` does not include. **Invalid Parameters**, which covers every other `-32602`, is available from a composable test server shipped in the Inspector repository. Build the test servers, start this one from the repository root, and call `trigger_invalid_params`:

```bash
node test-servers/build/server-composable.js --config test-servers/configs/xmcpheader-modern-http.json
```